Twenty turns into a chess-analysis session, Claude refuses one request and a different model answers. The C# developer considers purging all earlier reasoning from the history, fearing that the new model can't read it.

No purge is needed with client-side fallback (beta). `BetaRefusalFallbackHandler`, like the middleware in the other Claude SDKs, leaves thinking blocks untouched in turns that contain no `fallback` block, the marker of a handover between models. The API receives them and discards whichever ones the fallback model is unable to read.

Only a turn that does contain a `fallback` block is treated differently. There, C#, Go and Java remove the thinking blocks that precede the last `fallback` block. In Python, TypeScript, Ruby and PHP, the developer leaves those out after a fallback partway through a stream.